**I assumed Pacific Community Ventures' borrowers would still need a decent credit score, like at any lender. Is that so?**

No. The Claude case study says that the entrepreneurs Pacific Community Ventures (PCV) serves often apply with sparse financials, no credit score and no banking history. That is exactly the profile a conventional risk model is built to screen out. PCV's underwriters, the staff who decide on loan applications, have always made those calls through hours of conversation with applicants. When PCV considered AI for lending, the question it faced was whether underwriting could be sped up without importing the biases that community lenders exist to correct.